Code that removes a user from a workspace through the Claude API can read back which membership was deleted. The success response holds a `user_id` string for the user, a `workspace_id` string for the workspace, and a `type` field that labels the deleted object. Those three fields make up the return value of Delete Workspace Member, the beta organization endpoint at `DELETE /v1/organizations/workspaces/{workspace_id}/members/{user_id}`.